Agents, as Anthropic defines them in "The founder's playbook: Building an AI-native startup," are "specialized AI assistants that can read files, run commands, execute code, and even browse the web." The definition comes up in Chapter 02, where the playbook says the founder of an AI-native startup acts much more as an orchestrator of these agents and much less as an individual contributor.